**Skipping a hook when a plugin has no settings file**

When a project has no `.local.md` settings file for a Claude Code plugin, that plugin's hook can treat it as not configured and end right away with exit code 0. A bash `[[ ! -f ... ]]` test on the file path is enough, with the plugin's real name put in place of `my-plugin`. The plugin-settings skill, found in the plugin-dev toolkit in anthropics/claude-plugins-official, calls this the quick-exit pattern:

```bash
if [[ ! -f ".claude/my-plugin.local.md" ]]; then
  exit 0  # Not configured
fi
```